**Code review: an approve-everything loop for Claude Managed Agents**

The change under review is Python code for Claude Managed Agents (beta). It answers tool calls that wait for confirmation under a permission policy.

```python
with client.beta.sessions.events.stream(session.id) as stream:
    for event in stream:
        if event.type == "session.status_idle" and (stop_reason := event.stop_reason):
            match stop_reason.type:
                case "requires_action":
                    for event_id in stop_reason.event_ids:
                        client.beta.sessions.events.send(
                            session.id,
                            events=[
                                {
                                    "type": "user.tool_confirmation",
                                    "tool_use_id": event_id,
                                    "result": "allow",
                                },
                            ],
                        )
                case "end_turn":
                    break
```

**Event shape: correct.** A `user.tool_confirmation` takes the event ID of the tool call in `tool_use_id`, and `result` is either `"allow"` or `"deny"`. The IDs in `stop_reason.event_ids` are the calls still waiting for an answer.

**Scope: must be checked.** This pattern is meant only for a session that has no custom tools and does not run in a self-hosted sandbox. Please confirm both conditions before merging.

**Custom tools: incomplete.** A custom tool is one that your own system executes. When its call has `evaluated_permission` set to `ask`, it accepts this same confirmation event, but allowing it is half the job. The client then has to run the tool and send back a `user.custom_tool_result`. This loop never does that.

**Timing: fragile in two setups.** The loop acts only after the session goes idle. With workflow runs open, or with async tools in the session, a call can sit waiting for confirmation while the status stays `running`. For those sessions, react to the tool call itself: answer every `agent.tool_use`, `agent.mcp_tool_use` or `agent.custom_tool_use` event whose `evaluated_permission` is `ask` as it arrives.